Why might a service that classifies tickets with Claude contact the support ticket system more than it needs to? If the service retrieves the latest tickets on a schedule, the schedule is the thing to check. Retrieval that runs too often might produce unnecessary calls to the support ticket system. This is a known downside of the pull-based approach when its pull frequency is too high, although that approach remains easier to implement than the webhook-driven, push-based one.